**Replicating Papers: Before and With Claude Code**

Replication, in quantitative research, means trying to reproduce a paper's result. Anthropic's guide "The AI Investment Firm" contrasts how researchers used to handle this task with how they handle it using Claude Code on internal data.

| | Earlier practice | With Claude Code |
|---|---|---|
| Timing | Researchers put off replication until they had bandwidth to take it on | Researchers receive a first pass the same day they hand over the paper |

The same-day result is a first pass, and its code arrives ready for review. The guide describes what goes into it. A researcher gives Claude Code the paper as a PDF, and Claude Code then:

- reconstructs the methodology against internal data,
- tries to reproduce the result,
- runs out-of-sample and robustness checks, and
- writes a verdict, with the code ready for review.

Handing over papers is one part of a wider pattern of use that the guide reports. Researchers also work with Claude Code against their internal libraries and their backtesters, which test ideas on historical data. More and more, they run fleets of agents that generate, implement, and score signals. They frequently keep several Claude Code sessions going in parallel, and what they ask for ranges from quick answers to long, careful analysis.